A teacher, student, knowledge worker or team lead who has never touched an AI tool and has no technical training can still learn why generative AI behaves the way it does. The same is true of people who already use it daily in their jobs or studies. Nothing has to be completed beforehand to start the Claude Academy course written for this audience, "AI capabilities and limitations".